**One step in the middle of a Claude computer use batch errored out. What exactly do I report back for each call?**

Answer every block, in one of three ways. A batch here means several `tool_use` blocks from `computer_toolset_20260801` in a single response, run in order until one fails.

1. Actions that worked get their usual result, such as `OK` text or an image.
2. The action that failed gets `is_error: true` and a text description of what went wrong.
3. Each action after it, which you did not run, gets `is_error: true` with the halt text `Not executed: an earlier computer action in this turn failed.`

All of these results carry `"toolset_name": "computer"`. From them Claude can tell the successes, the failure and the skipped steps apart, and it makes a new plan on its next turn.